# Which Zoom RTMS payloads need base64 decoding

Text needs no decoding, while binary media does, in the SDK-free RTMS example of the Zoom plugin (anthropics/knowledge-work-plugins). Chat and transcript messages have their `content` logged directly next to `user_name`. Audio, video and screen share messages go through `Buffer.from(msg.content, 'base64')` first. The media WebSocket tells them apart by `msg_type`: audio is 14, video 15, screen share 16, transcript 17 and chat 18.

```javascript
function handleTranscriptData(msg) {
  console.log(`[${msg.user_name}]: ${msg.content}`);
}
```